Each evening, someone at a chess-training site refreshes a browser tab until Claude's bulk game annotations finish, then launches the publishing step by hand. The team wants the handoff automated.

A polling loop against the Message Batches API does it. The loop needs the batch's `id`, which appears in the response when the batch is created and can also be found by listing batches. In Python, retrieve the batch, stop when `processing_status` equals `"ended"` (all requests finished, results ready), and otherwise wait 60 seconds before asking again:

```python
import time
import anthropic

client = anthropic.Anthropic()
MESSAGE_BATCH_ID = "msgbatch_01HkcTjaV5uDC8jWR4ZsDV8d"

while True:
    message_batch = client.messages.batches.retrieve(MESSAGE_BATCH_ID)
    if message_batch.processing_status == "ended":
        break
    time.sleep(60)
```

The publishing step goes directly after the loop, so it starts only once the annotations can be fetched.